# Questions and Answers: When an MCP Server Needs More Than One Exchange

These answers apply to the Model Context Protocol (MCP), protocol version `2026-07-28`.

**Who normally starts an exchange?**
The client sends a request and the server responds. For messages that need no reply, MCP offers notifications.

**Can a server ask the client for input?**
Yes. The mechanism is the Multi Round-Trip Requests pattern.

**How does a server get a detail or an approval from the human user?**
It uses elicitation, a primitive (a building block that clients and servers offer each other) exposed by clients. A server calls on it to gather additional information from the user or to have an action confirmed. The method is `elicitation/create`, and the request reaches the client by way of Multi Round-Trip Requests. A server about to delete a file, for example, could use elicitation to ask the user to confirm.

**Can a server ask the client for an LLM completion?**
That was the role of sampling, a client feature that is deprecated as of `2026-07-28`. MCP provides no successor for requesting completions through the client. New implementations should connect directly to LLM provider APIs.

**What if the server needs more time, and no extra input?**
The Tasks extension addresses that case. It is one of the optional extensions that MCP layers on the core protocol, in addition to the server and client primitives. With Tasks, the server answers a long-running request with a durable handle. The client then polls for status and collects the result afterward.

| Server needs | Approach |
|---|---|
| User input or confirmation | Elicitation with `elicitation/create` |
| An LLM completion | Direct LLM provider API integration |
| Time to finish | Tasks extension (optional) |